Just 28 percent of healthcare and life sciences companies felt ready to handle the risk and governance that come with agentic AI, even though 72 percent planned to deploy it in the next two years. The finding belongs to Deloitte and appears in its 2026 State of AI in the Life Sciences and Healthcare Industry report, which Anthropic's Enterprise AI Transformation Guide for Life Sciences cites.